# Code review: updating internal tooling for Claude Code 2.1.334

These are a reviewer's comments on a pull request that adapts a team's setup to Claude Code 2.1.334, released December 1, 2026.

**Deploy script.** The script boots the gateway just to see whether its config is valid. This release added a check that skips the start, so call that:

```
claude gateway --config <file> --check config
```

A start now also flags a bad managed policy ahead of its Postgres connection.

**Managed `PostToolUse` hook.** The hook rewrites a tool's output into a format of our own. As of 2.1.334, when the tool can't use such a rewrite, Claude is handed an error saying so. Return the tool's own output shape if the rewrite is meant to survive.

**System prompt.** The text passed to `--system-prompt` is:

```
You review pull requests for the payments team.
__SYSTEM_PROMPT_DYNAMIC_BOUNDARY__
Current branch: fix-rounding
```

Approved. We run through a gateway, and there the release gave the text above the boundary line its own cache breakpoint. The same holds on Bedrock, Agent Platform and Foundry, or with experimental betas off.

**Dashboard mod.** The pane should take the whole screen. Set `placement: "full"`, which lets a mod's pane fill the terminal in fullscreen mode until the user presses Esc. Add `autoFocus` on the `Client` so that it receives keys from the start.

**Review rules.** Rules for one service can live in that service's folder, because local `/code-review` runs also follow REVIEW.md files in folders above a committed change.